**`skills/get` covers unlisted skills**

`skills/get`, the MCP method that returns one Agent Skill's entry, MUST be answered for every skill a server serves, whether or not the skill shows up in the server's `skills/list` result. This rule is in SEP-2640 (Skills Extension, created 2026-04-23, Final). A URI is already enough to read a skill; `skills/get` converts that URI into metadata and digests, the SHA-256 hashes of the skill's files. A never-listed skill can therefore be verified and content-bound, meaning approval is tied to the entry's `resources` set.